**Q: Our research feature on the Messages API searches a lot per request, and I'm worried the results will eat up tokens. Does anything trim them before Claude reads them?**

Yes, the web search tool has a feature for this called dynamic filtering. Claude runs code that filters the search results, and only the relevant content reaches the context window. Keeping just those parts means that search-heavy requests like yours use fewer tokens.

Dynamic filtering is the default on Claude 4.6 and later models when the tool version is `web_search_20260209` or later, so check both your model and the `type` value in your web search entry. Each search is still billed on top of what you pay for tokens.